# Reference table: which structured outputs guidance holds for Claude Opus 4.8

Anthropic's guidance on structured outputs for the Claude API describes two groups of models. One group is Claude Mythos Preview together with every model numbered 5.5 or lower, which includes Claude Opus 4.8. The other group is the models later than Claude 5.5. Several topics are written for the later group alone, sometimes with one item that reaches further. In the table, a strict tool is a tool defined with `strict: true`.

| Topic | Describes Claude Opus 4.8? | Item that still holds |
| --- | --- | --- |
| Streaming structured outputs | No | None |
| Note on citations with web search | No | None |
| Troubleshooting a strict tool call that is missing or cut off | No | Run tools only when the stop reason is `tool_use` |
| What happens when a strict tool call doesn't match | No | The strict tool use warning about when to run tool calls, which covers all models |
| Streaming strict tool calls | No | The same warning |
| Notes on strict tool inputs, for streaming messages and for fine-grained tool streaming | No | None |
| Order of properties in the schema rules | No | None |
| Schema compilation in the schema rules | No | The 429 error, which applies to all models |

The exceptions fall into two kinds. Two of them concern the moment at which an application runs a tool, and the remaining one is an error status. A developer on Claude Opus 4.8 follows those three items and sets the rest of these topics aside. For property order, Claude Opus 4.8 has its own rule: it writes required and optional properties in the sequence that the schema lists them.